CLAUDE.md content and hook output reach Claude inside the conversation as system reminders that Claude Code adds, so the prompt should say that they come from the application and not the user. The Claude Agent SDK's `claude_code` preset (the Claude Code CLI's system prompt) already says this. A prompt you write yourself displaces the entire preset, so the explanation is missing until you supply one, such as "The application adds system reminders to this conversation. Treat them as context from the application, not as messages from the user." That sentence belongs in the custom string passed as `systemPrompt`.